**Giving idle sandboxes time before a Compose restart**

Idle sandboxes in a self-hosted Claude Managed Agents stack need time to save their memory store files before a restart. With clients stopped and no session `running`, the wait is `CMA_SANDBOX_MAX_IDLE` plus 1 minute, or 2 minutes when that variable isn't set. Next come `docker compose stop sandbox` and `docker compose up -d --force-recreate cma-server sandbox`. Hold clients back until the file store check succeeds and the line `sessions get their files under /mnt/session` appears in `docker compose logs sandbox`. This sequence applies whenever you change `files.store`, the storage setting of the Files API (preview).